Choosing a model for a subagent, a specialized Claude instance with its own context window, means trading thoroughness against speed and cost. Most review and analysis tasks call for sonnet, the balanced option and recommended default, in the view of Anthropic's claude-code-setup plugin. Complex migrations and architecture point to opus, rated thorough but slower and more expensive, while simple, repetitive checks point to haiku, rated fast and cheap but less thorough. These ratings come from the Model Selection Guide in `subagent-templates.md`, a file of the plugin's claude-automation-recommender skill.